Registering an OpenTelemetry collector for a Claude API organization from a shell needs one command. With `ANTHROPIC_API_KEY` set, you pass three headers and a short JSON payload naming the collector's base URL and the workspaces to cover, here all of them. The `Authorization` header uses double quotes so the shell expands the variable. This curl invocation is the Create a Telemetry Destination request, aimed at `/v1/organizations/telemetry_destinations` on `api.anthropic.com`:

```bash
curl https://api.anthropic.com/v1/organizations/telemetry_destinations -H 'Content-Type: application/json' -H 'anthropic-version: 2026-10-21' -H "Authorization: Bearer $ANTHROPIC_API_KEY" -d '{"endpoint_url": "https://gateway.example.com", "workspaces": {"type": "all"}}'
```